A user may start a merger analysis in Anthropic's Investment Banking plugin without naming the buying company and the company being bought. Claude's instruction for that situation is to ask the user for deal details. If the acquirer and target were both supplied, the instruction is to work with those names. This conditional rule is part of the `/merger-model` command, which builds an accretion/dilution merger model and lives in the GitHub repository anthropics/financial-services.